Access tokens and credentials belong in GitHub secrets just as API keys do, and no sensitive value should be hardcoded in a workflow file. Where a short-lived token is possible, it is the recommended choice every time. Both points are guidance from the README of the Claude Code Base Action (`anthropics/claude-code-base-action@beta`), which lets GitHub Actions workflows run Claude Code.